A design agency opens a Slack channel for every client project, and Claude helps in each one. A developer is writing a cleanup job that drops quiet channels from Claude's configuration after a few idle weeks, assuming that a returning client's channel can be put back exactly as it was.

That assumption fails. Claude Tag is Claude working as a teammate in Slack, and the Claude Tag API, a beta limited to Claude Enterprise organizations, manages its channels. Removing a channel from Claude Tag is permanent: the channel's sessions and its memory are deleted, and the removal cannot be undone. For the agency, a project that is merely paused is a poor candidate for removal. The cleanup job should remove a channel only when the team accepts losing that channel's sessions and memory for good, for example after an account manager confirms that the project is closed.